Gradle and Maven are the two build tools that the Claude API quickstart supports for Java. Each has its own build file in the project: `build.gradle.kts` for Gradle and `pom.xml` for Maven. Only one of the two tools is needed, and it has to be on the `PATH`. A JDK is required as well, at version 25 or later. Either build file declares the Anthropic Java SDK as a dependency, so the choice of tool changes the file you write and the command you run.